**File checkpointing and Bash commands (Claude Agent SDK)**

File checkpointing in the Claude Agent SDK backs up files before the Write, Edit, or NotebookEdit tools modify them, so that `rewindFiles()` (TypeScript) or `rewind_files()` (Python) can restore an earlier state. A rewind doesn't undo changes that a Bash command made, such as an in-place edit with `sed -i`. The one exception covers files that the main conversation had already edited with a tool such as Write or Edit: in those files, the rewind also undoes the Bash change.